**Reviewing every runbook change before Claude Tag uses it**

Some teams want edits to their standing triage answers to go through pull request review. Claude Tag supports that workflow: any member of the Slack channel can have Claude draft the pull request, and once it is merged the update syncs to the organization with no manual step. The setup depends on an Owner, who registers a git repository and attaches it to the channel. The runbook then lives as a skill in that repository, known as a skills repository.